**Sample output of the stakeholder analysis**

The parallelization example in the Claude Cookbook "Basic workflows" notebook (December 19, 2024) includes recorded output from four concurrent LLM calls that shared one prompt. Each analysis was tailored to the concerns listed for its group and contained prioritized impacts with recommended actions. For Employees, whose input listed "Job security worries", "Need new skills" and "Want clear direction", the result covered job security, the skills gap and strategic direction. The notebook's Python code is a sample for demonstrating concepts, not production code.